mcp-server-fhir, from the anthropics/healthcare repository, has two write tools, both annotated `destructiveHint`:

```
create_resource(type, body)
update_resource(type, id, body)
```

They return 403 unless `connect()` was passed a write scope such as `user/*.cruds`. The server has no DELETE and no bulk export (`$export`); reads happen per resource and are scoped only by the clinician's auth. Since the server is experimental and not validated for clinical use, its README says not to point write tools at a production EHR (electronic health record system).